**A short model name in a hook**

Kofi keeps his team's shared Claude Code configuration. It contains several prompt hooks, each with a `model` field that names the model the hook uses. He has been pasting a full model name into every one and would prefer to write a single short word.

A model alias is that short word, such as `haiku` or `sonnet`. Claude Code 2.1.330 (November 20, 2026) changed prompt hooks to accept model aliases in their `model` field. Inside a prompt hook's definition, Kofi can write:

```
"model": "haiku"
```

or

```
"model": "sonnet"
```

Since alias support in prompt hooks arrived with 2.1.330, he should have teammates run `claude --version` before he commits the shortened configuration, to confirm that they have that release or a later one.